**Why a second Claude Code managed source backfires**

Two Claude Code managed sources on one device usually don't add up, because by default Claude Code takes most keys from a single one. A newly created source may be ignored, or it may hide the one already deployed. An administrator rolling out Auto mode classifier rules to Claude Desktop on 3P devices should therefore look for an existing managed-settings file, profile, or `HKLM` registry policy and put the `autoMode` block inside it.